**We all share one Unix login on the dev server. Is that fine for Claude Desktop SSH sessions, since the credential stays on each person's laptop?**

The credential doesn't stay on the laptop. When Claude Desktop signs Claude Code in for an SSH session with a Claude account, the sign-in's credential is held on the remote machine. Anyone who shares the user's login on that machine can read it, and so can whoever administers the machine.

Give each person their own account on the remote machine instead of a shared one. Separate accounts address the shared-login case, but the machine's administrators can still read the credential. A sign-in can last up to 30 days, so consider who administers a server before people connect to it.